The background service in Claude Code began starting from the user's home directory in v2.1.246. This service is what background sessions, the conversations that keep running without a terminal and appear in agent view (`claude agents`, research preview), depend on. As a result of the change, on macOS and Linux a starting directory that had been deleted or moved no longer blocked the service from starting.